**Does the project-artifact status page always come with a full set of tabs for background, plan, risks and FAQ?**

No, those four tabs are conditional. Anthropic's project-artifact plugin, which builds status pages for multi-workstream projects in Claude Code, adds background, plan, risks and FAQ tabs only "when they earn their place." The core of the page is an overview with success criteria, the sequence of workstreams, and a "Next steps" strip that stays visible at all times. All of this is delivered as one self-contained HTML file with tabs.